**I logged in to our self-hosted Claude Managed Agents server this morning, and now I've opened a second terminal window. How do I make sure the `ant` CLI talks to our server?**

Set the environment variable `ANTHROPIC_BASE_URL` to the URL that you passed to `cma-server-admin login`:

```bash
export ANTHROPIC_BASE_URL=https://cma.example.com
```

Your second window needs this command even if you ran it in the first, and so does every new terminal you want to use with the server. The intended habit is to keep one terminal for this server and set the variable there. When the variable is missing, `ant` can send a request to `api.anthropic.com` instead of your server.